Asking AI about sales calls, deals and pipeline is the stated purpose of one of the plugins in the Claude marketplace on claude.com. That plugin's own listing calls it "the context layer for your revenue org", where "org" is short for organization. The plugin is named Sybill, and its marketplace page is at claude.com/marketplace/plugins/sybill.